**Missing keys or nulls in Security posture results?**

*Most APIs I've used drop empty fields. When parsing Security posture results from the Compliance API, should I check whether keys like `desired_state` exist first?*

An existence check tells you nothing here. Every field in a Security posture results response is always present, and a field that has no value is sent as `null` instead of being omitted. For example, the `allowed_invite_domains` control, a security control with no recommended value in this sample, still carries both keys:

```json
"desired_state": null,
"attestation": null
```

Test the value for `null` instead. In a typed model, fields such as `setting_name`, `current_value`, `desired_state` and `attestation` fit best as required but nullable, since the key arrives every time and only its value may be empty.